A podcast search app answers questions from episode transcripts. The developer wants each reference to match one speaker's turn, so that it maps to a playback timestamp, but sentence-sized pieces don't line up with turns.

The Claude API's citations feature chunks plain text and PDF documents into sentences by default, and the chunk is the smallest citable unit. When more control over granularity is needed, as with transcripts or bullet points, custom content documents are the better choice. The API uses their content blocks as given and does no further chunking. The developer makes each speaker turn one content block and sets `citations.enabled=true` on the document. Citations then return a 0-indexed range of content block indices into that list, which the app can match against its own stored timestamps.